Shared technology does not guarantee a shared model across Anthropic's two vulnerability scanning options. Hosted Claude Security, in beta for Enterprise plans, powers its scans with a Claude Mythos model, and users receive findings without direct model access. With the other option, the models available in your Claude Code account determine what does the scanning, and they may differ. That second option is the Claude Security plugin for Claude Code.